**What one `anthropic.environment.work` span covers**

Each `anthropic.environment.work` OpenTelemetry span corresponds to exactly one work item. It is emitted by the environment worker and the work poller, the Anthropic SDK helpers that claim work items in a self-hosted sandbox. The span starts when a poll returns the work item and finishes when the handling of that item ends. The span is available from the CLI and from the SDK in Python, TypeScript, and Go.